# Go-live checklist: turning on file checks for Inference hooks

Work through this list before your organization switches on **Check files**. Inference hooks are limited to Claude Enterprise organizations, and file checks are in beta.

**1. Know what you're deciding.** When a member uploads a file that a file check covers, Anthropic posts a *file frame* to your AI security server (the HTTPS service that returns allow or deny verdicts). This happens before the file is stored and before Claude gets it. Each upload is settled by one verdict. While **Check files** is off, no file frames arrive.

**2. Keep the URL you already have.** File frames come to the endpoint that receives prompt frames and tool call frames, with identical headers and the same signature. Branch on the body's `type`: `"file"` marks an upload and `"tool_call"` marks a tool call frame.

**3. Remove any assumption that `messages` exists.** A tool call frame retains the prompt frame's top-level fields. A file frame drops `messages` and `model` and carries a `file` object.

**4. Don't count a passing connection test as coverage.** **Test connection** never sends a file frame, so the upload branch of your server goes unexercised. Feed that branch a body yourself. This one reflects **Send file content** being off:

```json
{
  "type": "file",
  "request_id": "req_def456",
  "tenant_id": "11111111-1111-1111-1111-111111111111",
  "session_id": "22222222-2222-2222-2222-222222222222",
  "actor": {
    "type": "user",
    "id": "user_01AbCdEfGhIjKlMnOpQrStUv",
    "email_address": "alice@example.com",
    "groups": [{ "name": "Finance" }]
  },
  "source": { "application": "claude-ai", "client": "web" },
  "metadata": {},
  "file": {
    "file_name": "q2-report.docx",
    "media_type": "application/vnd.openxmlformats-officedocument.wordprocessingml.document",
    "size_bytes": 48213,
    "sensitivity_labels": {
      "type": "found",
      "labels": [
        {
          "type": "mip",
          "label_id": "33333333-3333-3333-3333-333333333333",
          "entra_tenant_id": "44444444-4444-4444-4444-444444444444"
        }
      ]
    },
    "content": { "type": "not_sent", "reason": "not_enabled" }
  }
}
```

**5. Confirm the outcome.** Your handler should parse that body and answer with a verdict, such as `{"action": "allow"}`, without trying to read a transcript.